`allowed_inference_geos` is a workspace setting in Claude Platform's data residency feature. It lists the inference geos, meaning the geographies where model inference may run, that the workspace is permitted to use. When a Messages API request specifies an `inference_geo` value missing from this list, the Claude API returns a 400 error. For example, a workspace that allows only `"us"` rejects a request that asks for `"global"`.